Claude for Outlook, the add-in that brings Claude into the Outlook inbox and calendar, needs a mailbox on Exchange Online. It does not support Gmail, Yahoo, iCloud, IMAP, or POP accounts, even when those accounts are used inside Outlook. Exchange Online through Microsoft 365 is required, and mailboxes hosted on Exchange on-premises are not supported either.